The S2S OAuth with Redis pattern in the partner-built Zoom plugin (anthropics/knowledge-work-plugins) manages Zoom Server-to-Server access tokens automatically and needs no manual refresh logic. The token is cached in Redis with a TTL, or time to live. It auto-refreshes when that TTL expires, because the `tokenCheck` middleware requests a new token whenever Redis has none. Cleanup of the cached token is handled by Redis through the same TTL-based expiration.